Before a Zoom Team Chat chatbot can receive events, Zoom must know where to send them and must check that address. Both happen once, at setup. The developer enters an address in Zoom Marketplace, and saving it causes Zoom to send a validation request that verifies the endpoint. For development, the Zoom plugin's Team Chat webhook guide shows an ngrok address, `https://abc123.ngrok.io/webhook`; for production it shows one on the developer's domain, such as `https://yourdomain.com/webhook`. The setting is called the Bot Endpoint URL.